**Q: Does a deprecated MCP feature vanish automatically when its window runs out?**

No. SEP-2596, the Model Context Protocol feature lifecycle policy created 2026-04-17, treats removal as a deliberate choice by maintainers, not as a timer expiring. After the minimum deprecation window has elapsed, the Core Maintainers decide on removal while preparing a release, following the governance decision process. Before they remove anything, they MUST confirm that the migration target named in the deprecation SEP (the proposal that deprecated the feature), if it named one, is still Active. The design follows the tier advancement procedure in SEP-1730, the SDK Tiering System, in which advancement likewise happens because maintainers decide it.